**Is there a single summary from the code-modernization plugin, and does it need a connection to open?**

There is one, and no connection is needed. The code-modernization plugin for Claude Code writes a one-page report named `REPORT.html`, and it works offline. On that page you'll find the proof, the rules and the map, along with a next step that you can copy. The report was included in version 1.0.0 of the plugin, which is published in the anthropics/claude-plugins-official repository.